Message Batch access on Claude Platform is tied to the Workspace in which the batch was created. Two parties can reach the batch and its results: API requests made in that same Workspace, and users who have permission to view Workspace batches in the Console. Downloading batch results in the Console can additionally be disabled, either at the organization level or for individual workspaces.